A developer relations lead is ready to publish an internal command-line tool for anyone to use, and the team has already chosen the terms it will be released under. The tool bundles several libraries written by other people, and nobody has compared their terms with the chosen ones.

This is the outbound case in the `oss-review` skill of Anthropic's `ip-legal` plugin, found in the anthropics/claude-for-legal repository. Outbound code is code a team is preparing to open-source, and the outbound license is the one the team picks for the release. The skill tells Claude to check that the chosen outbound license is compatible with every embedded dependency.

He can invoke `/ip-legal:oss-review` with the repo path. The resulting memo includes an outbound check, and anything flagged as strong copyleft or license-unknown goes to an attorney before the code is released.